What to do after finishing one legacy module in the code-modernization plugin depends on whether the current phase is complete. The `modernize-transform` command rewrites a single module at a time, so the usual follow-up is the next module named in the modernization brief (`MODERNIZATION_BRIEF.md`, the document listing phases and their modules). When the phase has been finished, the command points instead to `/code-modernization:modernize-harden $system`, with `$system` being the name of the legacy system under modernization.